The self-serve HIPAA configuration in the Claude Console lets eligible organizations accept Anthropic's standard Business Associate Agreement (BAA) and enable HIPAA readiness for the Claude API themselves. It isn't available to an organization that has a zero data retention (ZDR) arrangement. For an explanation of how the BAA applies to an organization with ZDR, read the HIPAA Implementation Guide, published in the Anthropic Trust Center at https://trust.anthropic.com/resources.